**`tool_result` blocks in a manual Messages API loop**

A `tool_result` block carries a tool's output back to Claude, and its `tool_use_id` holds the `id` of the `tool_use` block it answers. The Claude Cookbook's hand-written Python zoom-tool loop sends them in three steps. It appends the assistant turn, builds one block for each tool call, and places the whole list in a single user message. In the code, `tool_calls` holds the response's `tool_use` blocks and `result` is the handler's output.

```python
messages.append({"role": "assistant", "content": response.content})
tool_results = []
for block in tool_calls:
    ...  # run the tool, producing result
    tool_results.append(
        {"type": "tool_result", "tool_use_id": block.id, "content": result}
    )
messages.append({"role": "user", "content": tool_results})
```